The maintainer of an open-source library built a release helper that sometimes calls `wait` on tests that have already finished. It happens after Claude answers the "started" notice with an empty response, which the helper discards, then glues the outcome onto the notice.

The tests are an async tool call on the Claude API, and the notice is its first running result. The API accepts one block with the text of both that result and the final one. But wording that says the work is still running can lead Claude to call `wait` and not report the outcome. The final result should replace the block alone, keeping the job ID:

```json
{
  "role": "user",
  "content": [
    {
      "type": "tool_result",
      "tool_use_id": "toolu_01",
      "content": "Job 12: 227 passed, 1 failed: test_login"
    }
  ]
}
```